A statistician on Claude's Enterprise plan opens a `.tex` manuscript that Claude sent her in a Claude Science chat. She wants to see the typeset pages, but only the LaTeX code appears.

On Enterprise plans, or when the file opens with an **Edit** button, opening a `.tex` file from Claude shows its **Source**, which is the LaTeX code. A **PDF** view appears alongside it only if Claude compiled one, so in her case none exists yet.

For a file made in the cloud, she can produce it herself by selecting **Make PDF** when there's no PDF. If a PDF exists but is out of date, the button to select is **Recompile**.